A long migration and a quick reactive fix deserve different numbers of consults. The migration runs more than a few steps, so the executor model asks the advisor model before choosing its approach and again before calling the work done. The fix follows directly from tool output just read, so repeated calls are unnecessary. Getting stuck (recurring errors, no convergence, ill-fitting results) or contemplating a different approach prompts another call. Claude Haiku 4.5 receives this schedule from Anthropic's Haiku coding prompt for the advisor tool, in beta on the Claude API.